With twenty minutes left, Nadia's agent answers every test prompt well. As a teacher she distrusts a perfect score on familiar questions, and she wants to learn whether her instructions hold up or merely fit the examples.

Anthropic's Agent SDK workshop (`anthropics/agent-sdk-workshop`) suggests two stress tests for people who finish a breakout early, a breakout being an exercise in assembling an agent from pre-built tools and sub-agents. The first is to go adversarial: try to make the agent give a wrong answer, then work out what prompt change would have prevented it. The second is to swap scenarios: copy another breakout's `data/` folder, the mock JSON that the tools read from, into your own and see whether the prompt still holds up. Nadia makes any prompt fixes in `config.py` and re-runs `./workshop breakout <name>`.